A developer at a small education startup likes to try new Claude capabilities as soon as they appear, including ones still in beta. His company buys its services through AWS, and he wonders whether going that route would leave him waiting for features that other developers already have.

With the Claude Platform on AWS, which became generally available on May 11, 2026, Anthropic says there is no such wait. All new features and betas ship on it the same day they go live on the native Claude API. According to Anthropic, the offering brought the full set of Claude API features to AWS customers for the first time. A beta that goes live on the native Claude API on a given day therefore reaches the developer through the Claude Platform on AWS on that same day.